**`system:auto` approvals in OpenShell**

`system:auto` is the actor under which the NVIDIA OpenShell gateway approves a proposal chunk (one accepted operation of a policy proposal) without a human. This happens when auto-approval is enabled and the prover, the gateway's automated check on the change, finds nothing new. The `CONFIG:APPROVED` audit event then carries:

```
auto=true
source=<mode>
prover_delta=empty
resolved_from=<gateway|sandbox>
```

The agent's `/wait` call returns approved in about 1 second. If the prover does find something, or `proposal_approval_mode` is `"manual"` or unset, the chunk lands in `pending` for human review. These details come from OpenShell's v0.1.2 policy advisor guide.